**Q: I'm using the single-agent-loop-kit and my folded version scores close to the last kept variant but loses a few tasks. Where should I look, and is there tooling to help?**

Read the traces of those tasks. For a fold, where a subagent becomes a skill and tools in the main agent, Anthropic's single-agent-loop-kit lists four usual causes:

- a skill description that does not trigger
- a rule that was dropped
- a tool that returns too little
- the main agent answering a neighbour's question with a tool it just gained

For tooling, `/claude-api hillclimb` can iterate on the skill and tool descriptions against the eval. The agent recommends the fix, and if the person agrees, it makes the fix and reruns the eval as the next variant.